The activity type `anthropic_access` marks a single manual view of an organization's retained covered content by an Anthropic employee or reviewer. Access Transparency, when enabled for a Claude Platform organization, writes one such activity per view into the Compliance API Activity Feed. Covered content here means prompts and responses sent through the Claude Messages API or Claude Code sessions, subject to the feature's exclusions. Automated processing of that content never writes an activity of this type.